**`limit` and `page` across role, group and member lists**

`limit` and `page` are the query parameters that paginate List Compliance Roles, List Compliance Groups and List Compliance Group Members in the Claude Compliance API. All three accept them exactly as the organization users endpoint does. Each response wraps its records in a `data` array and adds `has_more` and `next_page`. When `has_more` is `true`, send the `next_page` token back unchanged as `page`. The final page ends like this:

```json
"has_more": false,
"next_page": null
```